The release script at a karaoke-queue app already calls Anthropic's administrative endpoints, and its author wants it to hook up a Google bucket for Claude safety data as well. His draft has one step, "create bucket through the API," which doesn't match how setup works.

Customer-owned storage in Enterprise Frontier Safeguards (beta) keeps a workspace's Sealed Safety Data in his company's Google Cloud Storage bucket. Through the Admin API, setup runs in this order:

1. Register the bucket with the Admin API.
2. Create the bucket with a Terraform file obtained from the Claude Console.
3. Activate it with the Admin API.

Terraform builds the bucket, and an Organization Admin gets the file from the Console, so API calls alone don't finish the job. The alternative is the Claude Console route: create the bucket with Terraform and connect it in the Console.